`env` values in Claude Code settings overwrite the same variable exported in your shell. If more than one settings file defines a variable, the highest-precedence file's value applies. The exceptions are the variables Claude Code ignores in `env`, such as those that project and local settings can't set. To cancel a provider variable your shell exports, such as `CLAUDE_CODE_USE_VERTEX`, assign it an empty string:

```json
{
  "env": {
    "CLAUDE_CODE_USE_VERTEX": ""
  }
}
```